`.addTool(...)` can be called more than once on `AgentCreateParams.builder()`, which lets one agent in Claude Managed Agents (beta) combine toolsets. This Anthropic Java SDK example sets the model to `claude-opus-5-6`, adds the agent toolset `BetaManagedAgentsAgentToolset20260401Params` with its web tools off, and then adds an MCP toolset for a declared server.

```java
var agent = client.beta().agents().create(AgentCreateParams.builder()
    .name("GitHub Assistant")
    .model(BetaManagedAgentsModel.of("claude-opus-5-6"))
    .addMcpServer(BetaManagedAgentsUrlMcpServerParams.builder()
        .name("github")
        .url("https://api.githubcopilot.com/mcp/")
        .build())
    .addTool(BetaManagedAgentsAgentToolset20260401Params.builder()
        .addConfig(BetaManagedAgentsWebFetchToolConfigParams.builder().enabled(false).build())
        .addConfig(BetaManagedAgentsWebSearchToolConfigParams.builder().enabled(false).build())
        .build())
    .addTool(BetaManagedAgentsMcpToolsetParams.builder()
        .mcpServerName("github")
        .build())
    .build());
```